How do you get fallback behavior when Google operates the Claude service that you call? Use the client-side fallback pattern. The server-side alternative is not an option on Claude Models on Google Cloud (Google managed), because the offering lacks support for it. In request terms, the unsupported feature is the `fallbacks` parameter, so check your code for that name before running it against Google Cloud's Agent Platform.